**Where does the output of the claude-cookbooks notebook review end up?**

On the pull request, as a comment. The `notebook-review` command in Anthropic's GitHub repository anthropics/claude-cookbooks ends with an instruction, marked **IMPORTANT**, that tells Claude to post its review of the Jupyter notebooks and Python scripts with this command:

```
gh pr comment $PR_NUMBER --body "your review"
```

Here `$PR_NUMBER` stands for the number of the pull request, and the text of the review takes the place of `your review` after `--body`. The file `.claude/commands/notebook-review.md` permits this step by listing `Bash(gh pr comment:*)` in `allowed-tools`, the field at the top of the file that names the tools the command may use.